**`exclude_deleted_users` depends on `group_by[]=actor`**

`exclude_deleted_users` is valid in the beta Usage and Cost Analytics API only together with `group_by[]=actor`. A request that lacks the grouping gets a 400 error. With the grouping in place, rows are treated this way:

| Row's `actor` | Result |
| --- | --- |
| User with `deleted: true` | Dropped |
| Any other identity | Kept |
| `null` | Kept |